A progress indicator for a long coding task can be fed by brief streamed labels in which Claude Opus 5.6 says what it's working on. Choosing them involves a trade, because they replace the thinking summary. The feature is in beta and covers Claude 4 and later models. These labels are called thinking titles, and the setting that enables them is:

```text
display: "titles"
```